**Q: Am I right that when Claude Code does something, our other systems' logs will mostly just show the developer's name?**

Yes. By default, an agent in Claude Code runs under the identity of the developer who oversees it. Anthropic's enterprise guide to securing coding agents (November 23, 2026) explains that the agent acts inside a developer's session and that most logs outside Claude Code show only the developer's name. This differs from the usual arrangement of named accounts for people and per-workload identity for software. The consequence shows up during an incident: you may need to distinguish agent actions from developer actions so that you can respond appropriately.